One merge function handles every case in a supermarket shelf audit tool: when a Claude response was left out of `messages`, it glues old and new result text together. Sometimes Claude then waits for an audit that has ended.

The Claude API's async tool calls need two branches here. If the last `user` message holds a progress update (a late result with interim output), merging is correct: one block with both outputs and the new result's `status`. Phrases like "so far" may remain, since the API tells Claude a late result's `status`.

A first running result, the block that announced the job, is different. For a final result, the API accepts one block with both texts, but wording about work still running can lead Claude to call `wait` and not report the outcome. That block is replaced by the final result alone, keeping the job ID.